At an online tea shop, the Claude chatbot can explain the cancellation policy but cannot do anything about an actual purchase. Customers who ask "where is my order?" or "please cancel it" are told to send an email, and staff handle each one by hand.

Tool use closes this gap. It lets a Claude support chatbot look up customer information, retrieve order details, and cancel an order on the customer's behalf. Live data flows into Claude's replies, which makes service more personalized and efficient.

The developer lists the external systems or APIs the chatbot needs and defines a tool for each action. A tool definition does not perform the action. Claude signals which tool to use and with what arguments, the shop's code runs it, and the result returns as a `tool_result`. The customer service agent recipe outlines the approach: https://platform.claude.com/cookbook/tool-use-customer-service-agent.